Agents keep appearing on a translation bureau's self-hosted Claude Managed Agents server, and since everyone works from the command line with the one shared server API key, nothing ties the work to a person. The team wants each developer to act as themselves.

Terminal login fits: developers log in through the company's OpenID Connect identity provider and then use the `ant` CLI under their own identity. The work has four steps, split in half.

The administrator registers a native ("public") application in the identity provider, adds it to the provider's issuer entry in the settings file with `login_client_id` and `login_scopes`, and restarts the servers.

Each developer then logs in from the top of the extracted archive and points `ant` at the server, in a terminal kept for it:

```bash
./cma-server-admin login https://cma.example.com
export ANTHROPIC_BASE_URL=https://cma.example.com
```

Skipping the export lets `ant` send requests to `api.anthropic.com`.